**Which members to check after a custom role rollout in Claude Enterprise**

Five kinds of member are worth checking once role-based permissions are live in Claude Enterprise. One should have a feature and find it working; another should not have it and find it greyed out. The other three are a person in several groups, a person in no group at all, and a newcomer arriving through single sign-on (SSO). The first two checks are the granted state and restricted state tests, and the last three are the edge cases.